To stop a removed plugin inside a chat, task, or Code session that a member already has open, a Claude for Government administrator should have that member quit Claude Desktop completely and then start it again. Chats, tasks, and Code sessions begun after the app has synced the removal need no such step, as the plugin is unavailable to them. This describes administrator plugin removal on Claude Desktop 1.46388.1 and later, while earlier versions hold on to the plugin, including its hooks, until the member takes it out.